**Do I need to register with PlaceCall and buy credits before I can connect it to Claude?**

Separate registration isn't needed. To connect the PlaceCall plugin, which makes AI phone calls to US businesses, you sign in with Google or email, and a PlaceCall account is created for you automatically. That new account comes with free credits. Usage does run on credits, though: both calls and place suggestions, where PlaceCall proposes businesses to call, use prepaid credits from that account. So asking for suggested businesses draws on your credits, as does placing a call.